**"Ask Claude to continue": message order and visibility**

"Ask Claude to continue" recovers an unfinished turn in Resumable Messages (beta, Claude Platform) when no resumption token is usable. The developer places a `user` message after the turn's complete blocks. Preparation comes first: tool results and block removals must be done before the request goes out. The incomplete block is invisible to Claude by default, and the only way to show it is to copy its text into a `text` block positioned last in the `assistant` message.